**Interview guide: screening an engineer who will build long-running agents on Claude Fable 5.2**

*Question 1: What is a context window, and how does it relate to training data?*

A strong answer describes all the text that the model can refer to while producing a response, and counts the response itself as part of it. The candidate should call it something like working memory and keep it distinct from the large corpus used to train the model.

*Question 2: An agent on the Claude API runs for a very long time. What eventually happens, and what do you reach for first?*

Listen for two points. A conversation that keeps growing will approach the context window limit. The primary strategy for long-running conversations and agentic workflows is server-side compaction. A candidate may recall that chat interfaces such as claude.ai can manage the window on a rolling "first in, first out" basis. That is accurate for those interfaces, so ask again what they would use on the API.

*Question 3: With thinking enabled on Claude Fable 5.2, do thinking blocks from earlier assistant turns remain in context?*

They do by default. The same holds for Claude Fable 5.1 and Fable 5, and for Claude Mythos 5.2, Mythos 5.1, Mythos 5 and Mythos Preview.

*Question 4: How does that affect capacity and cost?*

A complete answer has two stages. Thinking is billed once as output tokens at the time Claude generates it. Because Claude Fable 5.2 keeps the blocks, they then become input to later requests, fill the window as other input does, and are billed as input tokens with the rest of the history.